Felix dropped a Python logging script into his agent project's `.claude/hooks/` folder and expected it to fire whenever the agent saved a file. Nothing happened.

He has built half of a hook, a script that the Claude Agent SDK runs automatically around tool calls. In the Claude Cookbook chief of staff setup, a hook has two parts in two places. The script in `.claude/hooks/` defines what happens, and the configuration in `.claude/settings.local.json` defines when it is triggered. Felix needs the second part:

```json
"hooks": {
  "PostToolUse": [
    {
      "matcher": "Write",
      "hooks": [
        {
          "type": "command",
          "command": "$CLAUDE_PROJECT_DIR/.claude/hooks/report-tracker.py"
        }
      ]
    }
  ]
}
```

This entry runs `report-tracker.py` after a Write call completes. To change the behavior, he edits the script; to change the timing or the watched tool, he edits the settings. His `ClaudeAgentOptions` also needs `setting_sources=["project", "local"]`.